**We have five eval variants of our Claude app and nobody remembers what `v3` was. How do we get readable names into the report from the claude-api skill?**

Write the name at the top of each variant's `change.md`, the file that records what changed and why. The report builder takes the first non-heading line of that file and uses it as the variant's one-line description. For example:

```markdown
Shorter system prompt with two worked examples

Removed the repeated tone rules because they conflicted with each other.
```

Leave the directory called `v3`. Renaming it to something descriptive would backfire, because the builder silently ignores any variant directory that isn't named exactly `baseline` or `v<N>`.